**Q: Cache diagnostics shows as unsupported on Vertex AI. We use Claude Models on Google Cloud (Anthropic managed), which is also Google Cloud, so we're out of luck too, right?**

No, that listing is about another platform. Vertex AI availability, and availability notes that just say "Google Cloud", describe Google's Vertex AI. Claude Models on Google Cloud (Anthropic managed) is operated by Anthropic, and its baseline is the first-party Claude API, where cache diagnostics is available.

Start any feature check from first-party support, then see whether the feature is among this platform's exceptions: OpenTelemetry API spans, fast mode, thinking block-binding controls, per-message `effort`, Managed Agents webhooks, MCP tunnels, computer use, self-hosted sandboxes, server-side `fallbacks`, fine-grained tool streaming, `inference_geo` and user profiles. Cache diagnostics isn't among them, so the first-party status applies.